**Changing the injection locations of a vault credential**

An injection location is a part of an outbound request, either the body or a header value, into which a Managed Agents vault credential's secret is substituted. Two rules govern a change to these locations in the beta Claude API. At least one of them has to remain enabled afterward, and omitting one preserves its current setting. The value below enables `header` and leaves `body` as it was. Such a change is expressed with `BetaManagedAgentsInjectionLocationUpdateParams`.

```json
{"header": true}
```